# Handover memo: finishing a certificate option change on our Helm MCP tunnel

**Goal.** Our Claude Enterprise MCP tunnel is getting a new certificate option. That takes a second install, which replaces the default Helm install that we run today.

**Done so far**

- I looked at whether to remove the first install early, that is, before the second is set up. That applies only when three things hold together: the second install needs a certificate authority (CA) that isn't on the tunnel yet, another install uses the tunnel's second CA, and no other install except added hosts shares the first install's CA. We have no other install, so the second condition fails and I skipped the step.
- For the record, had all three held, the order would have been to remove the first install's added hosts, then remove the install using its own name and directory, with an Owner revoking its CA if nothing else used it.
- I chose `gateway.replicaCount` of `1` for the second install, which keeps us at three tunnel clients (pods and hosts).

**Left for you**

1. Set up the second install with the new option and that count, under its own install name and in a new directory. Go through the Helm setup from start to end, as another install of an existing tunnel.
2. Run the setup page's tool call test. Do not remove the first install, or move any added hosts, until the second install passes.
3. Remove the first install with its own name and directory. An Owner revokes its CA if nothing else uses it.
4. Decide on replicas. With the first install gone, you may raise the second install's `gateway.replicaCount` to the first install's value and apply the change. It is optional.